**Q: Ours is a docs repo, and Code Review marks things 🔴 Important that we'd call minor. Are we stuck with its idea of severity?**

You can redefine it in `REVIEW.md`, the review-only instruction file. The default calibration in Claude Code's Code Review targets production code, so a docs repository, a config repository or a prototype might want a much narrower definition. State which classes of finding are Important and which are Nit at most. A backend service might write:

```markdown
## What Important means here

Reserve Important for findings that would break behavior, leak data,
or block a rollback. Style, naming, and refactoring suggestions are
Nit at most.
```

Escalation works too, for example treating any `CLAUDE.md` violation as Important. Some `REVIEW.md` instructions need the root file on a protected default branch.